**Questions and Answers on the k12-teacher-skills Rubrics**

Learning Commons and Anthropic jointly developed these rubrics to benchmark K-12 classroom materials generated by the skills in Anthropic's k12-teacher-skills repository and similar artifacts.

*Is a lesson rigorous enough if students get correct answers to hard problems?*
Correct answers alone do not satisfy the "critical thinking demanded" check in the Rigor bucket. One task or prompt, at minimum, must have students explain their reasoning, evaluate a strategy or connect representations.

*What are the ELA rubrics based on?*
They are grounded in the science of reading. They also look for any unsupported practices that should be removed from lessons.

*Do the rubrics expect teachers to use a lesson exactly as written?*
No. An Output/Formatting criterion named "designed for teacher adaptation" anticipates changes. It says that teacher-facing outputs should explicitly mark the non-negotiable elements, namely curriculum sequence, grade-level demand and discourse structure, and give the reasons. The purpose is to offer teachers who adapt a lesson a principled basis for deciding what to keep.

*Can every criterion be scored accurately from the generated documents alone?*
Not all of them. The skills depend on the Learning Commons Knowledge Graph (KG), and criteria that cite specific KG-sourced content need access to the KG for accurate scoring against real model outputs. Standard progressions, IM misconceptions and learning components are examples of such content.

*What does the Knowledge Graph contain?*
It is a curated and structured dataset. Its contents are academic standards, learning progressions, misconceptions and high-quality instructional materials.